**Two places where cloud credentials take over in a self-hosted setup**

Running a self-hosted sandbox for Claude Managed Agents (beta) involves authentication on the worker host and on your own machine. Through Claude Platform on AWS or Claude Models on Google Cloud (Anthropic managed), both use the cloud platform's own credentials. On your machine, these replace the Claude API key. On the worker, they replace the credential that the Claude Console generates for an environment, the environment key, which does not work on those two platforms.